**Changing the prompt for one Claude Managed Agents session only**

*Here's my situation: one of our runs needs a different system prompt, maybe a different model too. I thought that configuration was locked to the agent, so do I have to make a second agent for this?*

A second agent is not needed. Claude Managed Agents normally takes the model, system prompt and tools from the agent object (`Model`, `System` and `Tools` in the Anthropic Go SDK). A session can replace any of them by supplying its `agent` field in the `agent_with_overrides` form.

The override applies to that session only, which fits a one-off run. It does not remove the need for an agent, since every session still requires one that already exists. In Go, sessions are created with `client.Beta.Sessions.New`, in the `Beta` namespace.